# A note to a teammate starting the Java SDK v3 upgrade

You asked why our Claude Managed Agents module stops compiling on Java SDK v3, the major version that uses Claude API version `2026-10-21`. Many of the errors share one cause. A required field with only one possible value used to have its own enum, for example `BetaManagedAgentsTextBlock.Type` with the single member `TEXT`, and v3 deletes those enums.

Start with files that import from these `com.anthropic.models.beta` packages, since nearly all the removed enums were the `type` of a class there: `sessions`, `agents`, `environments`, `vaults`, `memorystores`, `deployments`, `deploymentruns`, `dreams`, and `userprofiles`.

For code that reads, `type()` no longer exists on these classes. `_type()` hands back a `com.anthropic.core.JsonValue`, so compare it with another `JsonValue`:

```java
// Old
if (message.type().equals(BetaManagedAgentsAgentMessageEvent.Type.AGENT_MESSAGE)) {}

// v3
if (message._type().equals(JsonValue.from("agent.message"))) {}
```

For code that builds, delete the `.type(...)` call and then count the required fields that remain. A text block has one left, its text, so you get a choice between the builder and a new `of` factory:

```java
BetaManagedAgentsTextBlock a = BetaManagedAgentsTextBlock.builder()
    .text("Hello Claude!")
    .build();

BetaManagedAgentsTextBlock b = BetaManagedAgentsTextBlock.of("Hello Claude!");
```

With zero left, the old `of(type)` factory is removed, and an empty builder does the job:

```java
BetaManagedAgentsAlwaysAllowPolicy policy =
    BetaManagedAgentsAlwaysAllowPolicy.builder().build();
```

Leave optional `type` fields alone, because they still have enums.